Real traffic should not reach a newly configured Enterprise Frontier Safeguards workspace (beta, Claude Platform on AWS) until you have evidence that its encrypted prompts, responses and model reasoning, called Sealed Safety Data, are landing in your own bucket. Get that evidence with harmless test requests, free of sensitive data. Then look in the bucket set under **Sealed Safety Data storage**, note when the first new object arrives, and wait 10 more minutes. The objects appear under `slab/` or `safeguards-data/slab/`. For a bucket that a different workspace already sends data to, ask your Anthropic account team instead.